**Can I defer only some browser use tools and keep the others loaded, to save a bit of context?**

Not within one toolset. In the Claude API, the browser use toolset (`browser_toolset_20260801`) and the computer use toolset (`computer_toolset_20260801`) each defer and expand as a single unit.

`defer_loading`, the setting that holds tools out of context until tool search discovers them, is specified per member tool in the entry's `configs` object. Even so, it has to resolve to one identical value across all enabled members: all of them deferred, or none.

Loading follows the same rule. When Claude discovers a deferred toolset through tool search, every enabled member enters context at once, so there is no loading of members one at a time.